**Q: I've been logging runs and rides on Strava for years and I'm curious about hooking it up to Claude. My understanding is that I could ask it about my own performance and maybe get training suggestions, not just a list of activities. Is that right?**

Yes, that matches how the Strava listing in the Claude marketplace describes the integration. According to the listing, you'll be able to ask questions about your Strava performance. It gives three example uses: helping to spot patterns in your training, suggesting improvements, and cheering you on. Those examples aren't presented as a closed set, since the listing ends the sentence with "or whatever else you can dream up."